An operations lead at a small sports broadcaster is deciding whether her team can run more than the video library from Claude. Their daily work includes controlling who may watch what, looking after channels, and maintaining advertising settings.

The Brightcove MCP server, which connects Claude to a Brightcove account for work in plain language, reaches into these areas. Its listing in the Claude marketplace says that users can manage playback authorization, playback rights and delivery rules. It also says that users can manage Cloud Playout channels and SSAI ad configurations. Beyond those, the server works with four other named parts of Brightcove: Gallery, Interactivity, Audience and Social.

A team member could therefore ask Claude to adjust a delivery rule or manage a Cloud Playout channel. Every action runs under the permissions of the Brightcove account that signed in.